# Post-incident review: billing refusals after an operator change

**Context.** Our product uses linked billing, a beta part of Claude Platform OAuth on the Claude API that charges a request to a customer's Claude organization. The app's operator service account is the service account chosen for the app in the Claude Console. Last week we replaced it with a new one.

**What happened.** One background worker still held the old account's credential. Every request it sent for a customer came back as `403 user_profile_not_billable`. The on-call engineer emailed three customers a relink prompt, and nothing changed.

**Root cause.** A request that bills a customer must authenticate as the app's operator service account or carry a customer's access token. The replaced account no longer operated any OAuth app, so it was refused. An API key not bound to a service account would have failed the same way. Updating the worker's credential fixed the problem.

**What we should have checked, in order:**

1. The credential on the request.
2. Whether operator-only authentication is turned off. With it off, the service account alone can't bill anyone, even a customer shown as **Linked**, and only the customer's own access token works. An expired token calls for an OAuth token refresh. Relinking is for when we hold no refresh token or the refresh returns `invalid_grant`.
3. The customer's organization and how it pays.
4. A cause that only Anthropic can see. When the customer is **Linked** and the request is correct, we send a refused request's ID to Anthropic support, or to an Anthropic account team if we have one.

Linking the same organization again can resolve only the second item, so the emails could never have helped.

**Action item.** Handle this code together with `user_profile_billing_not_authorized`, because a request that fits causes of both can receive either one.